**If a second organization is needed for HIPAA readiness, does the first one's negotiated pricing cover it?**

*Asking about how zero data retention and HIPAA readiness interact on Claude Models on Google Cloud (Anthropic managed).*

Having negotiated pricing on the first organization isn't enough. Enabling HIPAA readiness in the Claude Console requires an organization without a zero data retention (ZDR) arrangement, so an organization with ZDR has to set up a separate organization, and that organization lives in another Google Cloud project. The separate organization also needs active negotiated pricing with Anthropic. You then open the Claude Console with the `roles/claude.admin` role to enable HIPAA readiness, which is permanent for that organization once turned on.